**Avoiding repeated generation of Claude test data**

Once Claude has produced a set of test cases for evaluating a prompt, there is no need to request them over and over. Writing the result to disk right after generation keeps it available. Claude Academy's "Claude with Amazon Bedrock" course does this in Python by calling its dataset function, `generate_dataset()`, and dumping the returned value as JSON:

```python
dataset = generate_dataset()
with open("dataset.json", "w") as f:
    json.dump(dataset, f, indent=2)
```

The saved evaluation dataset ends up in a file named `dataset.json`.